**Glossary: labels that govern the Security posture page in claude.ai**

Several labels around this page look alike, and they sit at different levels of the interface.

**Security posture (menu item).** The entry under **Organization settings** in claude.ai, at claude.ai/admin-settings/security-center.

**Security Center.** The heading of the page that the menu item opens. The menu label and the heading differ, but they refer to one page.

**Role.** What decides whether a member may see the page, attest on it, clear an attestation, or turn the page off and on. No role gives access unless Security posture is available to the organization.

**Admin permissions.** A tab on a custom role. The remaining labels all come from this tab.

**Owner access.** A row of its own on the **Admin permissions** tab. It is not one of the choices inside the **Security posture** row.

**Security posture (row).** The row on the same tab that can give a custom role access to the page. Organizations on a HIPAA-ready Enterprise plan do not have it.

**Can view.** A setting within the **Security posture** row. Its holder sees the page and can do nothing further there: no attesting, no clearing, no turning it off or on.

**Can manage.** The other setting within that row. Its holder sees the page, attests, and clears attestations, but cannot turn the page off or on.

A member may qualify through more than one route. The first match then applies, in a fixed order: Owner, Primary owner or **Owner access** first, **Can manage** second, **Can view** last.